**My workspace is on a card labeled "Anthropic managed" and I don't remember choosing it. What does it mean?**

**Anthropic managed** is the Claude Console card for workspaces that use Anthropic-managed storage, which is storage that Anthropic runs. The card is the default for the Claude models that require 30-day data retention, which may be why you landed there without picking it. A workspace on Anthropic-managed storage isn't on Enterprise Frontier Safeguards (EFS, in beta), because Anthropic keeps encrypted copies of that workspace's prompts and responses. EFS requires customer-owned storage, where that encrypted data goes to a bucket in your own cloud account.